A freelance developer has set up a daily bug-ranking report for a client's online shop. The client now asks for it in the team chat, and she would like a worked example to follow before writing the event-handling code herself.

Her report comes from the Sentry triage Managed Agents quickstart, found at `managed-agents/sentry` in the GitHub repository `anthropics/claude-quickstarts`. Its production notes point to a sibling quickstart, `../slack`, as the one that has the webhook pattern.

She needs that pattern because the scheduled agent leaves `TRIAGE_REPORT.md` in the session's files and does not send it to an inbox. The delivery route that the notes describe is to register a `session.status_idled` webhook, download the report, and post it to Slack. The `../slack` quickstart is her reference for the webhook part of that route.